Lin copied a short example of an argument-suggestion request into her Model Context Protocol (MCP) client. It carried only the method name, the prompt reference and the partly typed value. A teammate reviewing the code asked whether anything was missing.

Something was. Under the MCP 2026-07-28 specification, every request MUST include the required `_meta` fields, and `completion/complete`, the method a client uses to get completion suggestions, is no exception. Short examples may drop this metadata for brevity, but a real request cannot. The `_meta` request metadata covers `io.modelcontextprotocol/protocolVersion`, `io.modelcontextprotocol/clientInfo` and `io.modelcontextprotocol/clientCapabilities`. Lin's fix is to have her client attach the required `_meta` fields to each `completion/complete` call, as it must for any other request.